**Annotated example: a decoded workload authorization grant**

Agents in Claude Managed Agents can obtain an access token for your MCP server under their own identity. Anthropic sends your OAuth token endpoint a workload authorization grant (beta, by request), a short-lived JWT naming the agent and its organization, and your server verifies it before returning a token. Decoded, the header looks like this:

```json
{
  "alg": "ES256",
  "typ": "oauth-wag+jwt",
  "kid": "key-..."
}
```

The `kid` value selects the issuer's key for signature verification. Compare the header's `alg` with that key's `alg`, currently `ES256`, and fail on a mismatch. A header that declares `none` or an HMAC algorithm is never acceptable. The `typ` value has to be `oauth-wag+jwt`.

Here are four of the claims:

```json
{
  "iss": "https://identity.anthropic.com/issuers/iss_abcdefghijklmnopqrstuv",
  "aud": ["https://auth.example.com"],
  "tenant": "iss_abcdefghijklmnopqrstuv",
  "agent_id": "agent_011CYm1BLqPXpQRk5khsSXrs"
}
```

Two different issuer URLs appear. The one in `iss` is the customer issuer, which belongs to Anthropic and identifies the organization running the agent. The one in `aud` is your server's issuer, which identifies your authorization server. If your issuer is `https://auth.example.com`, this `aud` passes because that URL is the array's sole item. The same URL as a bare string would also pass, and anything else would not.

The `tenant` claim repeats the ID at the end of `iss`. That may look redundant, because Claude Managed Agents assigns a unique issuer URL to every customer. Some other issuers, however, serve many customers and distinguish them by `tenant`, so consider requiring it to match the customer too.